**When an earlier effort measurement goes stale**

Migrating to another Claude model, substantially rewriting a prompt, or seeing the workload shift are all reasons to measure effort settings again. The relationship between effort, quality and cost on the Claude API is specific to both the workload and the model. Repeating the measurement requires the original sample and the check that judged outcomes, so both should be preserved. Running them again after one of these events is a re-sweep of the effort curve.